**Keeping Legacy ZDR while using Covered Models internally**

An organization with an existing legacy zero data retention (Legacy ZDR) arrangement may want Covered Models, which ordinarily need 30-day retention, for internal use while staying under that arrangement. For supported Covered Models, there is an application for this. Its scope spans three platforms: Claude Models on Google Cloud (Anthropic managed), Claude Platform on AWS and the Claude API. What the organization applies for is called a data retention exemption.